**Q: So the review command in Windsor.ai for Local Business auto-posts answers to every Google review as it comes in?**

No. The command is `/review-replies`, and it differs from that description in two ways. First, it looks for Google Business Profile reviews that have no owner reply, so its target is the unanswered ones. Second, it does not publish on its own: it drafts the replies and publishes them after you approve. The order is find, draft, approve, publish. The command is part of the Windsor.ai for Local Business plugin in the Claude marketplace, which works through Windsor.ai.